**The tres-report-create workflow**

In the TRES Finance plugin for Claude Code, the tres-report-create skill lays out its work as a checklist. Step 0 clarifies report type, date range and currency. Step 1 triggers the export with GraphQL through the MCP `execute` tool. Step 1b derives the report from the schema if it isn't in the skill's tables. Step 1c verifies that a report row was created by polling on its exact name, which catches silent failures. Step 2 polls the report query until status == DONE. Step 3, which is optional, downloads and analyzes the file.